**Where `@tool` functions run**

Functions decorated with `@tool` and bundled by `create_sdk_mcp_server()` run locally. The Claude Agent SDK for Python executes them in the same process as the application, and no subprocess is involved. `@tool` marks an async function as a tool the model can call, and `create_sdk_mcp_server()` groups such functions for the `mcp_servers` option. When the model chooses a tool and its arguments, the SDK runs the function in-process and returns the result to the model.